Resumable Messages, a beta feature of the Claude API, affects how a `pause_turn` response is continued. That stop reason means the API paused its server-side loop for server tools on a long-running turn. If the request enables Resumable Messages, continue the paused response with its resumption token. A continuation request that has the feature enabled but carries no token can return a 400 error.